Marshall Gould is co-founder and CEO of Juno, an AI health assistant for chronic illness. "A lot of people treat this as a minority community, when in fact one in three adults live with a chronic condition," he said in Juno's Claude case study. He added that many people with a chronic condition look fine on the outside. Gould and his co-founder both live with chronic conditions, and while earning a master's in genomic medicine at Oxford he researched how people with chronic illness use social media.